Rule evaluation in Workload Identity Federation for the Claude API happens by ID. A federation rule (`fdrl_...`) holds the match criteria a JWT must meet, and the client states in its exchange request which rule to use. Anthropic then verifies that the JWT satisfies the criteria of that particular rule. There is no implicit rule search, even though a single federation issuer can have many rules.